**We run our Claude Enterprise MCP tunnel stack on two clusters, managed by Argo CD. Can I add a new route on just one of them and let sync handle it?**

Do the work on both. The steps for adding a route, which maps a name to an internal MCP server, have to be followed on every cluster or host where the tunnel stack runs. Those steps are checking the proxy's server certificate, mapping the name to the server, checking the proxy settings, and applying the change.

For Argo CD, switch automated sync off while you go through them. The route itself goes under `gateway.config.routes` in your chart values. Editing the values is not the end of the job: the last step is to apply the change to the running tunnel stack.